When reviewing code that calls the Claude API from a Claude Managed Agents (beta) cloud sandbox with `limited` networking, look for several patterns. One is authentication with another Claude organization's key or token. A second is creating or updating an agent, session, environment, or deployment. API calls that save vault credentials or change memory stores are also worth flagging, as is the redemption of a fallback credit. Each is an example of activity affected by the Claude API restrictions on limited sandboxes.